**Design note: enabling directory reads on a server with generated skills**

*Context.* Our MCP server implements SEP-2640, the Skills Extension (Final, created 2026-04-23). Some of our skills are generated dynamically, so their entries carry `"resources": "dynamic"` in place of a file manifest. For those skills, `resources/directory/read` is how a host discovers the files at all.

*Decision.* We set `directoryRead` to `true` under `io.modelcontextprotocol/skills` in `capabilities.extensions`. The boolean defaults to `false`, and clients MUST NOT call the method unless we declare it.

```json
{
  "capabilities": {
    "extensions": {
      "io.modelcontextprotocol/skills": { "directoryRead": true }
    }
  }
}
```

*Obligations.* Once declared, the method MUST work for every directory within the skill namespaces that we serve as individual files. Each directory level in such a namespace is a directory resource, identified by the `mimeType` value `inode/directory`. For a skill like `pdf-processing`, that includes the root `skill://pdf-processing` as well as subdirectories such as `skill://pdf-processing/templates`.

*Scope beyond skills.* Nothing ties the method to skills. We MAY support it on any other directory resource we serve, whatever its URI scheme, and that choice is left open for now.

*Large folders.* Paging follows the `resources/list` contract. We include `nextCursor` in a result when more children remain, and the client sends that value back in the optional `cursor` parameter to fetch the following page.

*Known limit.* Directory reads do not improve a dynamic skill's standing. Such a skill has no content integrity and cannot be content-bound, and listing its folders does not supply what the entry lacks. A host MAY decline to load it even though its files are discoverable.